No warning appears when a Claude Messages API request asks for caching at the top level and ends in a block that cannot take a breakpoint. Two outcomes are possible. The breakpoint may land on an earlier block, the closest one that qualifies, or the request may go uncached because no block qualifies. Both results follow from the silent backward search that automatic caching (a top-level `cache_control` field) performs for an ineligible last block.